**Why does `message[:role]` come back `nil` in Ruby?**

*Built with `.new(role: :user, ...)`, so the role is definitely there. `to_h` doesn't show it either.*

In the Claude Ruby SDK v2 (API version `2026-10-21`), an instance built with `.new` leaves `:role` out of `to_h`, and `message[:role]` is `nil`. The `message.role` method still returns the role.

Type checks shifted as well: `message.is_a?(Anthropic::MessageParam)` is `false`, while a `when Anthropic::MessageParam` branch and `grep` continue to match.

```ruby
# Before
typed = messages.select { _1.is_a?(Anthropic::MessageParam) }
roles = typed.map { _1[:role] }

# After
typed = messages.grep(Anthropic::MessageParam)
roles = typed.map(&:role)
```